Doubling the number of repeated runs in an eval can leave the largest uncertainty untouched. Consider a Claude-powered app whose tuned prompt synthesizes a corpus once per variant, after which every rep is scored against that one corpus. The confidence intervals describe only how noisy it is to score a fixed build. A second generation from the identical prompt might score quite differently, and no gate in the hill-climb would register that. Memory stores and retrieval indexes share the blind spot, which is known as build variance and can be the larger term.